A release engineer is reviewing project settings before her company ships its Windows video client. She reaches the dropdown that picks which C++ runtime the program uses and wants the right value for both development and shipping builds.

For a project on the Zoom Video SDK for Windows, the Build Errors Guide in the Zoom plugin (in Anthropic's knowledge-work-plugins repository) gives one value per configuration. The setting is in Visual Studio under C/C++ → Code Generation → Runtime Library:

- Debug: Multi-threaded Debug DLL (/MDd)
- Release: Multi-threaded DLL (/MD)

Both choices are DLL variants, and the Debug switch carries an extra lowercase `d`. Because the values differ, she checks each configuration separately, confirming /MDd for Debug and /MD for Release.